`Ultrareview could not launch` is the opening part of a Claude Code error, and the cause follows it after a colon. Read that reason first. If it concerns sign-in, plan, or provider, compare your setup with the Ultrareview requirements. Ultrareview is the Claude Code feature behind the `claude ultrareview` command.